A student building a club website has a free Zoom account and wants a script that pulls meeting details for every event. He needs to know how fast the script can go, and how much it can do in a day, before Zoom starts refusing it.

The rate-limits reference in the Zoom Plugin, a partner-built Claude plugin in Anthropic's knowledge-work-plugins repository, lists the main Zoom REST API limits for Free accounts by endpoint category, the group into which Zoom sorts each call:

- Light: 4/sec and 6,000/day
- Medium: 2/sec and 2,000/day
- Heavy: 1/sec and 1,000/day
- Resource-Intensive: 10/min and 30,000/day

On the Free plan, every category has both a short-window cap and a daily cap. Get A Meeting is a Light call, so his script can fetch at most four meetings per second and 6,000 per day, while List Meetings, a Medium call, allows two per second and 2,000 per day.